**Q: A Claude Code plugin won't install, and the error says "An npm plugin source must name a registry package." What is that telling me?**

A marketplace is a catalog that Claude Code installs plugins from, and this plugin's entry in it uses an `npm` source. Before fetching anything, Claude Code checks the entry's `package` value, and it refused this one. The same sentence can appear when such a plugin fails to install, update, or load.

The message names the rejected value and gives the reason, for example:

```text
"github:acme/formatter" was not installed: it is not an http or https link.
```

The problem is in the marketplace entry, so the marketplace's owner has to change it. Report the message to them if the marketplace isn't yours.